Marcus builds booking software for yoga studios. Yesterday he created an OAuth app in the Claude Console, selected "Sign in with Claude for individuals," and accepted the terms. Today his login page looks the same as before, and his business partner asks why nobody can use a Claude account yet.

Creating the app is only the start of Sign in with Claude, a beta feature. Next, Marcus adds his redirect URIs, the addresses people are sent back to after signing in, and sets up client authentication, which is how his app proves its own identity. Then he adds a sign-in button to his app's login page. With those pieces done, he can test with up to 10 test users, verify his domain, and publish the app for review. The Claude Platform Docs carry the full steps.